**Prompt review: tightening a wobbly instruction**

A colleague submits this instruction for a large language model and reports inconsistent results:

```text
Make this report summary better and more insightful.
```

The review below uses Claude Academy's course "AI capabilities and limitations".

**Comment 1: run the diagnostic before retrying.** For any unexpected output, the course says to name the property in play, place the task on that property's spectrum from capability to limitation, and choose a targeted fix over another generic attempt. The property here is Steerability, the amount of control that instructions give.

**Comment 2: the request sits at the loose end.** "Better" and "more insightful" are abstract, and nobody can verify them. Abstract requests are one of three places where the course says steering slips, alongside long reasoning chains and demands for native precision. Watch also for the two named steerability failures, reasoning drift and letter-over-spirit.

**Suggested change.** Short, concrete, verifiable asks work reliably:

```text
Summarize this report. Respond as a table, under 100 words.
```

Anyone can check whether the output is a table and whether it stays below 100 words.

**Comment 3: further study.** The course links its four properties (Next Token Prediction, Knowledge, Working Memory and Steerability) to the 4D Framework and practices calibrated trust by locating tasks on each continuum. That framework's human competencies, Delegation, Description, Discernment and Diligence, are taught in the companion course, "AI Fluency: Framework & Foundations". One course covers the human side and the other the machine properties that those competencies answer to. They can be taken in either order, with no need to complete AI Fluency first.